Platform support for programmatic tool calling covers four places, each through the Messages API:

- Claude API
- Claude Platform on AWS
- Claude Models on Google Cloud (Anthropic managed)
- Microsoft Foundry (hosted on Anthropic)

The feature lets Claude call your tools from code in a code execution container, and its status is stable on all four. It works on select models only, and the model lists are not identical across these platforms.